**Naming my Claude API tools. Is `weather` fine?**

Go more specific: `get_current_weather` is the better choice. A tool in the Claude API is a function that you describe with a name, a description and an input schema so that Claude can call it. The bare noun `weather` names a topic without saying what the tool does, while `get_current_weather` states both the action and what comes back. Names such as `search_database` and `send_email` follow the same clear pattern. A definition with the specific name looks like this:

```json
{
  "name": "get_current_weather",
  "description": "Get current weather for a location",
  "input_schema": {
    "type": "object",
    "properties": {
      "location": {
        "type": "string",
        "description": "City and state, e.g., San Francisco, CA"
      }
    },
    "required": ["location"]
  }
}
```